Whether a computer use request on the Claude API needs a beta header depends on the version it declares. The header `computer-use-2025-01-24` accompanies `computer_20250124`, and `computer-use-2025-11-24` accompanies `computer_20251124`; these beta versions work on the models listed for them. No header is involved for their stable successor, `computer_toolset_20260801`, or for the first release of the browser use tool, `browser_toolset_20260801`.